Before adding a credential for `uploads.example.com` with the Claude Tag API (beta, Claude Enterprise organizations only), check whether any of your Bundles has a block entry for that host on port 443. A block entry, the rule that refuses Claude's requests to a host, matches every port by default. One such entry in any Bundle is enough to stop the new credential, while existing credentials are handled by the order of precedence that ranks matching entries and credentials. The error returned for the new credential is `credential_host_restricted`.